The `resources` list of `client.beta.sessions.create` is where a Claude Managed Agents session receives its codebase, through a `github_repository` entry. It sits next to `agent`, `environment_id`, `async_tools` and `title`. The repository is specified here, on the session, and not on the agent. This Python call assumes an existing `agent` and `environment`:

```python
import os

session = client.beta.sessions.create(
    agent={"type": "agent", "id": agent.id, "version": agent.version},
    environment_id=environment.id,
    async_tools={"type": "enabled"},
    title="Code review session",
    resources=[
        {
            "type": "github_repository",
            "url": "https://github.com/owner/repo",
            "mount_path": "/workspace/repo",
            "authorization_token": os.environ["GITHUB_TOKEN"],
            "checkout": {"type": "branch", "name": "main"},
        }
    ],
)
```